Hana's research assistant works through long sessions in which analysts paste report after report. When a session gets too big for the model, her code makes its own request to shorten the old messages and splices the result back in.

The Claude API's compaction feature covers this job. On long multi-turn tasks a conversation can outgrow the model's context window, and to keep going the earlier turns have to be condensed into a summary that takes their place. Compaction writes that summary for her.

Writing it takes time, so Hana has to choose how it is triggered. At a token threshold, the request that crosses the threshold writes the summary first, and that turn waits longer. On demand, a separate request returns the summary, and it can be sent in the background so that no turn waits for it.